**Discard the old text or merge it? Finishing a job after a dropped reply**

Whether earlier text survives depends on which block sits in the trailing `user` message. Say a data import finishes just after the application dropped an empty reply from Claude. If that block was a progress update such as "40,000 rows loaded", its output is combined with the outcome in one replacement block, which takes the final result's `status`. If the block merely opened the call as running, only the outcome remains, plus whatever identifies the work, like the job ID. Async tools on the Claude Messages API call that opening block the first running result.